**Remove Workspace From Service Account and the implicit default-workspace membership**

Remove Workspace From Service Account, an endpoint of the Claude API's beta organization API, does nothing when it targets a service account's implicit membership in the default workspace, meaning a membership that is not held as an explicit row. In that case `DELETE /v1/organizations/service_accounts/{service_account_id}/workspaces/{workspace_id}` returns 200, but the call is a no-op and the membership persists after it.